**Should the picture and my question be two separate user messages when calling Claude, one after the other?**

One message holds both. In the Claude API, a `role: "user"` message can take `content` as an array of blocks where a text-only request would use a string. Put the image block first and follow it with a text block that carries the question. The request goes through the ordinary `client.messages.create` call, shown here with the TypeScript SDK:

```typescript
const response = await client.messages.create({
  model: "claude-opus-5-6",
  max_tokens: 16000,
  messages: [
    {
      role: "user",
      content: [
        {
          type: "image",
          source: { type: "url", url: "https://example.com/image.png" },
        },
        { type: "text", text: "Describe this image" },
      ],
    },
  ],
});
```

The array has the same layout for an embedded base64 image, where only the image block's `source` object differs.